**A shorter resource block can change what Claude does in Slack**

Trimming a line during a cleanup of Terraform files has an effect in Claude Tag (Claude's Slack settings, whose API is in beta for Claude Enterprise organizations only). Say a channel block loses `enabled = true`. On apply, the channel's stored value is cleared, and an inherited value, such as the workspace's, governs instead. Only a channel's reply mode survives being left out. The cause is that an `anthropic_beta_claude_tag_*` channel or workspace resource is a complete declaration of settings.